**Q: My Zoom Cobrowse app has both an SDK Key and an API Key. I assumed the API Key goes in the token, since the token is for authentication. Is that right?**

No, the token takes the SDK Key. In the Zoom Cobrowse SDK the two credentials serve different purposes. The SDK Key appears in the CDN URL that loads the SDK and in the `app_key` claim of the JWT, the signed token your server issues, written as `app_key: "SDK_KEY"`. The API Key is only for optional REST API calls and is not used in the JWT at all. The `zoom-cobrowse-sdk` skill in the partner-built Zoom plugin for Claude (anthropics/knowledge-work-plugins) names this exact mix-up, putting the API Key instead of the SDK Key in `app_key`, as a common mistake.